Which settings must match the login token, and which are the team's own choice? A developer at an animation studio asks this while connecting company logins to storyboard-review agents on a self-hosted Claude Managed Agents server. The answer lies in the issuer entry under `auth.issuers`:

```yaml
auth:
  issuers:
    - name: okta
      issuer_url: https://login.example.com/oauth2/default
      audiences: [api://cma-server]
```

Two fields correspond to claims in the identity provider's tokens. `issuer_url` must equal the `iss` claim, and `audiences` lists the values that the `aud` claim can carry, such as the identifier under which the server was registered.

`name` is a label for the issuer in log lines. The server also records it as part of the creator of each resource, so the studio should settle on it early and leave it unchanged once people have created resources.